An operations manager at a furniture retailer is happy for Claude to work inside the team's other apps, but he doesn't want employees giving it standing permission to alter things there. Two terms describe his situation. Connectors let Claude work in other apps, and "Always allow" is the setting that lets Claude act in those apps without asking. His company uses Claude Desktop on third-party (3P), where Claude runs through a provider the organization chooses, such as Amazon Bedrock. Since the week of December 7–11, 2026, admins of 3P organizations can stop people from choosing "Always allow" for actions that could change something. The control applies in chats and in Cowork, so he asks the company's admin to turn the option off for those actions.